Claude can find a message in a public Slack channel it was never added to, because Claude Tag's workspace search reaches public channels across the workspace by default. To confine search to the public channels Claude has been added to, an Owner of the Claude organization switches from the default value, **All public channels**, to **Only channels Claude is in**. Those are the two values of the setting named **Channels Claude can search**.